Before placing an MCP server behind a tunnel, confirm that the tunnel's proxy can reach it over IPv4. No other IP version is supported on that leg of an MCP tunnel, a Claude Platform feature in research preview. The leg is the proxy-to-upstream connection. It is separate from the outbound hop between cloudflared and the tunnel edge, which is the one covered by the egress range in the network requirements.